A quiz grader that needs nothing but A, B or C can get that from Claude Opus 4.5 (deprecated on Anthropic-operated platforms) with two settings in the Python SDK:

```python
import anthropic

message = anthropic.Anthropic().messages.create(
    model="claude-opus-4-5-20251101",
    max_tokens=1,
    messages=[
        {
            "role": "user",
            "content": "What is Latin for ant? (A) Apoidea, (B) Rhopalocera, (C) Formicidae",
        },
        {"role": "assistant", "content": "The answer is ("},
    ],
)
```

The closing `assistant` text, called a prefill, ends where the letter belongs, so the letter comes first. The one-token limit ends the reply there, which gives `output_tokens` of 1 and `max_tokens` as the `stop_reason`. Longer answers require a larger limit.